Priya runs the backend for a small online shop and wants production errors turned into pull requests automatically. She starts the Sentry autofix server, and it exits with "classic branch protection rule but no ruleset", even though her main branch already looks protected.

The Sentry autofix quickstart (`managed-agents/sentry-autofix` in anthropics/claude-quickstarts) exits when no active GitHub ruleset requires a pull request for the branch named in `GITHUB_BASE_BRANCH`. The message is either "is not protected" or the one Priya saw. A classic branch protection rule does not satisfy the check, and a ruleset in Evaluate mode does not count either.

Priya needs a ruleset that requires a pull request for that base branch, with its enforcement set to Active. With that ruleset in place, she can start the server again.